**Finding the output of a finished Message Batch**

The output of a batch submitted to the Claude API's Message Batches API is delivered as a `.jsonl` file. No link to it is given while the batch is still running; one appears when processing ends, meaning every request has succeeded, errored, been canceled or expired. In the example response the address is the batch's path plus `/results`, that is `https://api.anthropic.com/v1/messages/batches/<batch id>/results`. The Message Batch object carries this link in its `results_url` field. Because the file may list results out of request order, use `custom_id` to pair them up.